**Briefing: portfolio status, risk and the monday.com tools for Claude**

*What it is.* At claude.com/marketplace/plugins/monday, the Claude marketplace offers monday.com project management and CRM (customer relationship management) to add to Claude. The stated coverage runs from tasks, boards, forms and workflows to projects, milestones, dependencies, dashboards, portfolios, cross-project portfolio status and critical paths.

*What it can flag.* The listing says that agents using the monday.com AI Connector can surface three kinds of trouble: overdue work, at-risk work and deadline risk. They can do so across monday.com boards, items, owners, projects and portfolios.

*What it can build or change.* The connector has 24 tools in total. Boards and their contents appear in the names `create_boards_and_projects`, `create_items_and_tasks` and `update_items_owners_and_status`. Process and intake appear in `create_workflows_and_approvals` and `create_forms_and_intake`, while reporting and communication appear in `create_dashboards_and_portfolios`, `create_notifications_and_updates` and `create_update`.

*What else is in the tool list.* Workspaces have two tools, `create_workspace` and `list_workspaces`. The list also contains `create_folder`, `move_object` and `manage_agent`. Three tools are spelled with hyphens where most others use underscores: `get-timeline-items`, `create-timeline-item` and `create-sequence`.